Two practices improve a draft from Claude Cowork: adding an example to match and asking Claude to flag uncertainty. For the first, drop an example you like into the working folder, the folder Claude has access to, and Claude matches your structure and voice. For the second, add "flag anything you're not confident about" to the prompt, which tells you where to look first when you review.